A ZDR (zero data retention) arrangement on some other Anthropic organization has no effect on your organization for Claude Models on Google Cloud (Anthropic managed). To get ZDR for this offering, make the request through your Anthropic account representative. Even then, the arrangement might not apply to every model. Review the offering's data retention terms before you move any workload that relies on ZDR.